**Q: Unleash Feature Flags plugin: what's actually in it?**

Three components: two skills and one server. The Unleash Feature Flags plugin for Claude Code, listed in the Claude marketplace, includes a skill named `featureops` and a skill named `migrate-gitlab-flags`, plus a bundled Unleash MCP (Model Context Protocol) server that runs on your computer and backs both skills. The `featureops` skill manages feature flags with Unleash, from evaluating whether a code change needs a flag through to cleaning up stale flags. The `migrate-gitlab-flags` skill moves a codebase from GitLab Feature Flags to a modern Unleash v8 server.